The team behind a restaurant inventory app already has Claude read supplier invoices, one PDF at a time. They plan to submit the invoices in bulk and expect to rewrite the Python helper that packages each file.

That rewrite is unnecessary with the Message Batches API, which processes many PDFs in one request. Each batch entry has a `params` object holding a regular Messages API call, and a PDF inside it uses the same `document` content block as usual. A `text` block with the question follows it:

```python
content = [
    {
        "type": "document",
        "source": {
            "type": "base64",
            "media_type": "application/pdf",
            "data": pdf_data,
        },
    },
    {"type": "text", "text": "List each line item and its price."},
]
```

Here `pdf_data` is the invoice encoded as a base64 string. The list becomes the `content` of a `user` message in the `messages` field of `params`, so the existing helper's output can be reused.